A fitness coaching app streams Claude's replies through a hand-written event parser that collects only the readable text and fills other fields with empty strings. First messages work. Every follow-up to the Claude API fails with a 400 `invalid_request_error`:

```text
messages.{i}.content.{j}: Invalid `signature` in `thinking` block
```

Thinking blocks carry Claude's reasoning along with a signature, and this message appears when that signature was cut short, changed, or sent empty. The parser ignores the `signature_delta` stream event, so the app sent back an empty one.

Two changes fix the app. It builds the streamed message with the SDK's helper, which keeps the `signature_delta` event. It also stores the whole signature, unchanged, so that the block goes back complete on the next turn.